**`/meetings/{meetingId}/recordings/registrants`**

`/meetings/{meetingId}/recordings/registrants` is the root path for recording registrants in the Zoom Meetings API, as listed in the partner-built Zoom plugin's Meetings reference (anthropics/knowledge-work-plugins). GET lists registrants and POST creates one. The `questions` subpath reads and updates registration questions, and the `status` subpath updates a registrant's status.

```
GET    /meetings/{meetingId}/recordings/registrants             meetingRecordingRegistrants
POST   /meetings/{meetingId}/recordings/registrants             meetingRecordingRegistrantCreate
GET    /meetings/{meetingId}/recordings/registrants/questions   recordingRegistrantsQuestionsGet
PATCH  /meetings/{meetingId}/recordings/registrants/questions   recordingRegistrantQuestionUpdate
PUT    /meetings/{meetingId}/recordings/registrants/status      meetingRecordingRegistrantStatus
```